A high school English teacher is preparing a class debate on whether AI only makes writing quicker or can also make it more thoughtful. She wants a quotation from someone in the industry who claims both.

Nathan Baschez, founder and CEO of Lex, an AI-powered writing platform that uses Claude, made that case in Anthropic's case study. He said, "AI can help you agonize less while writing, getting work done faster. But it can also push you to think more deeply about your content."

He then offered a prediction and the means behind it: "By facilitating fluid revisions and offering diverse perspectives, Claude will ultimately help create better writing for everyone." The teacher can present the first statement as his view of what AI can do, and the second as his forecast about Claude, resting on fluid revisions and diverse perspectives.